**`left_click` in a TypeScript desktop driver**

`left_click` is the method that performs a mouse click in a subclass of `BetaAbstractComputerToolset20260801`, the beta class for Claude's computer use tool in the Anthropic TypeScript SDK. Its input, `BetaComputerLeftClickInput`, has `coordinate`, which is either `[x, y]` or null or undefined; the empty cases mean a click wherever the cursor already is. Its `text` field names a modifier key to hold, such as `"shift"`. The method has no return value, and the result that goes back to Claude says `Clicked.`

```typescript
protected override async left_click(
  ctx: BetaToolsetCallContext,
  input: BetaComputerLeftClickInput
): Promise<void> {
  await this.display.click(input.coordinate, input.text); // your own wrapper
}
```